Up to 24 hours since last use is how long a JSON schema remains cached when it is sent with a Claude Platform request to shape the response. Only the schema is cached; the prompt and Claude's output go unstored. These are the zero data retention (ZDR) terms of structured outputs, whose ZDR eligibility is marked qualified, with restrictions that apply to Covered Models.